An engineering operations lead deploys a short list of readable paths for Claude Code's sandbox. Looking at a developer's session, he finds extra paths in effect that came from the developer's personal settings file.

This is the normal merge. Claude Code combines the sandbox lists across the settings files that a session loads, apart from locked and excluded sources. To make the organization's list the only one, he uses a managed-only lock. `allowManagedReadPathsOnly`, a Boolean in `sandbox.filesystem`, limits `allowRead` to entries from managed settings, the settings an organization deploys. In `managed-settings.json`:

```json
{
  "sandbox": {
    "filesystem": {
      "allowManagedReadPathsOnly": true,
      "allowRead": ["/srv/tools"]
    }
  }
}
```

A matching lock, `allowManagedDomainsOnly`, does the same for allowed domains. When `allowManagedDomainsOnly` is `true`, Claude Code can also ignore some entries in a repository's settings files.